`severity` is a string field on each finding sent through `report_findings`, the custom tool that parallel subagents use to report back in Anthropic's orchestration mode example (Claude API, Python SDK, `claude-opus-5-6`). An `enum` limits it to four values:

```python
"severity": {
    "type": "string",
    "enum": ["high", "medium", "low", "info"],
},
```

One level up, the tool's input object requires two properties. `summary` is a string holding two or three sentences of synthesis, and `findings` is the array of objects in which each `severity` value appears.